# Comparison: Foreign Exchange and Fixed Income Tools in the LSEG Connector

The LSEG Connector is offered in the Claude marketplace on claude.com, where it is listed as "LSEG" and can be selected with "Add to Claude". Its listing says that it gives real-time access to London Stock Exchange Group's financial market data ecosystem across asset classes and domains. Two of those asset classes, foreign exchange (FX, the trading of currencies) and fixed income (bonds and similar debt instruments), can be compared through the tool names.

| | Foreign exchange | Bonds and fixed income |
|---|---|---|
| Tools compared | 4 | 5 |
| Price tools | `fx_spot_price`, `fx_forward_price` | `bond_price`, `bond_future_price` |
| Other tools | `fx_forward_curve`, `fx_vol_surface` | `fixed_income_bond_reference`, `fixed_income_risk_analytics`, `yieldbook_scenario_calculation` |
| Name prefixes | `fx_` for all four | `bond_`, `fixed_income_`, `yieldbook_` |

Each group has two tools whose names end in `_price`. Beyond those, the groups diverge. The FX names add a forward curve and a volatility surface, while the fixed income names add bond reference, risk analytics and scenario calculation.

One FX tool belongs to a second family as well. A curve plots a rate or price against time to maturity, and the LSEG Connector lists four curve tools. `fx_forward_curve` is the only one with an `fx_` prefix. The other three are `interest_rate_curve`, `credit_curve` and `inflation_curve`. None of the five bond and fixed income tools in the table has "curve" in its name.